A test writer argues for each option on a draft question and finds that two of them hold up. She has to decide between deleting one option and rewording the question.

Gate A of Anthropic's k12-check-for-understanding skill covers this case. In Gate A, Claude writes the strongest case for every choice and counts the survivors. An item with exactly one survivor passes. An item with two or more is unanswerable as written, usually because the key rests on a property that the stem, the question text, never named.

The skill lists two repairs in order. The first is to name the property in the stem while keeping the distractor, which is the intended wrong choice. The second is to remove the choice. Under that ordering, the test writer would try rewording the question before deleting anything.